**Where stage, amount and per-product prices live in Salesforce**

Quantities and prices for individual products are held in `Quantity`, `UnitPrice` and `TotalPrice`, next to `Product2Id`, `PricebookEntryId` and `OpportunityId`; those six fields belong to the `OpportunityLineItem` object type. Stage, value and outcome are tracked elsewhere, in `StageName`, `Amount`, `CloseDate`, `Probability`, `IsClosed`, `IsWon` and `ForecastCategory`, along with `Name`, `Type`, `LeadSource`, `AccountId` and `OwnerId`. The object carrying that second set is `Opportunity`, as listed in the Salesforce REST API reference of the salesforce-api skill in anthropics/claude-tag-plugins.